Outreach is listed as a plugin in the Claude marketplace on claude.com, where its page carries an "Add to Claude" link. According to the listing, the plugin brings Outreach knowledge and actions into Claude. The listing names three intended results for teams: they can move faster, combine insights across systems, and complete advanced revenue tasks without switching tools. These benefits are the listing's own description of the plugin.